**So every call I make to Claude from my shell scripts starts with the same huge system prompt. Can I cache that over plain HTTP, and how would I attach the setting?**

Yes, using prompt caching in the Claude Messages API. Send `system` as an array of text blocks and add `"cache_control": {"type": "ephemeral"}` to the block containing the shared prompt. The marker is a field on that block, beside `type` and `text`.

```bash
curl https://api.anthropic.com/v1/messages \
  -H "Content-Type: application/json" \
  -H "x-api-key: $ANTHROPIC_API_KEY" \
  -H "anthropic-version: 2026-10-21" \
  -d '{
    "model": "claude-opus-5-6",
    "max_tokens": 16000,
    "system": [
      {"type": "text", "text": "<large shared prompt...>", "cache_control": {"type": "ephemeral"}}
    ],
    "messages": [{"role": "user", "content": "Summarize the key points"}]
  }'
```

Swap the placeholder for your real prompt. The response fields `usage.cache_creation_input_tokens` and `usage.cache_read_input_tokens` let you confirm cache hits.